Finding one's way through an enterprise codebase with millions of interdependent lines of code is the coding use case in Anthropic's guide "Building effective AI agents." The aim is for teams to grasp sophisticated software systems sooner and then write, document and maintain code with greater efficiency. The company that the guide profiles for this work is Augment Code, which accesses Claude through Vertex AI on Google Cloud.